**Exercise set: an inherited Linked billing app**

You take over an OAuth app that uses Linked billing, a beta Claude Platform OAuth feature that bills your product's Claude usage to each customer's own Claude organization. Some customers approved only the deprecated scope `org:billing_attribution` and have no tokens of their own. Try each problem before reading its answer.

**1.** Which Python value belongs in the approval that gives these customers their own tokens?

```python
a = "org:billing_attribution offline_access"
b = "org:billing_attribution billing:attribution offline_access"
c = "billing:attribution offline_access"
```

*Answer:* `c`. The deprecated scope must be requested alone, so `a` and `b` both earn `invalid_scope` on the pushed authorization request, the call that names the scopes to `auth.claude.com`.

**2.** On the app's **Permissions** tab in the Claude Console, `billing:attribution` under **Billing** is on. Is the tab ready?

*Answer:* Only if **Offline access** is on as well. Both settings come before the new approval.

**3.** The permissions are correct, but the app has no default workspace. Can the approvals begin?

*Answer:* Not yet. The app needs a default workspace first, and calls made with a customer's own access token will run in it.

**4.** A teammate wants to turn off operator-only authentication today, while some customers are still on the deprecated scope. What happens to them?

*Answer:* Billing them stops. The app bills these customers solely as its operator service account, the identity that the back end authenticates as. With operator-only authentication off, nothing except a customer's own access token can bill, and these customers don't have one. Have them approve again with value `c` before changing the setting.